Five is the largest number that a user on a free Claude account can create when it comes to projects. A paid plan is not required to use the feature, since it is open to every Claude user, free accounts included. The limit of five is the condition that free users need to plan around when setting up projects.